To revive one particular session after shutting down a Claude Code Remote Control server, open that session at claude.ai/code and copy the URL segment between `/code/` and any `?`. That segment is the session's ID. In the directory where the server ran, pass it to `claude remote-control --session-id <id>`, which serves only that session and stops when it finishes. Having archived the session since the shutdown is no obstacle on Claude Code v2.1.228 or newer, where both `--session-id` and `--continue` take it out of the archive.